Before a permanent write to their library, an advisor should see exactly what they are agreeing to and be able to reply with a word. A proper request states what would be saved, where it goes, its name, its purpose of running risk and stress-test analytics, and that it can't be deleted afterwards. It also offers both answers, including leaving the analytics out. Telling the advisor that a save is about to happen is not a request. These requirements govern saves to a portfolio analytics platform such as BlackRock Advisor Center in the `/pre-meeting` skill of Anthropic's Claude for Financial Advisors plugin.